Claude gains access to GitHub repositories in Slack wherever an attached Bundle grants them. In Claude Tag, the Bundle is the object that carries this repository access. An organization that wants its own systems to look up or swap out those repositories does so through the Claude Tag API. That API is limited to Claude Enterprise organizations, is still in beta, and has the beta header `experimental-claude-tag-2026-10-21`.